A vault on the Claude API platform is a container, scoped to a workspace, that holds credentials agents use to access external tools. `platform_vault_created` is the activity that the Compliance API's `GET /v1/compliance/activities` feed records when one is created. It has a `vault_id` string such as "vlt_01HX..." for the new vault, and `workspace_id` is optional.

```json
{
  "type": "platform_vault_created",
  "vault_id": "vlt_01HX...",
  "workspace_id": "wrkspc_01HX..."
}
```